Covered Models, when called through Claude in Microsoft Foundry, come with a 30-day data retention requirement. The exception is a customer who qualifies to use these models with zero data retention. Qualification shouldn't be assumed from the subscription's status: a customer whose Azure subscription already has legacy zero data retention (Legacy ZDR) should still ask the Anthropic account team whether they qualify.